**A trace of who signed off remains after clearing**

At a company building event-ticketing software, a developer clears a security sign-off that he made by mistake in claude.ai. Later a colleague mentions seeing a record that he made it, which surprises him.

The sign-off was an attestation on the Security posture page in claude.ai, a record of how the organization stands on a security control. Apart from the attestation itself, the Activity Feed can hold a separate record of who attested. That record never includes the comment, the written answer saved with the attestation.

Because the record is separate, these actions do not delete it:

* Clearing the attestation
* Replacing the attestation
* Deleting the account
* Deleting the organization

His colleague can learn from the feed record that he attested, but not what he wrote in the comment.